The error handler of a recipe-planning app treats every failed attempt to start an agent session the same way: it logs "bad request" and moves on. Its developer wants to single out the failures caused by the tool setting on new sessions.

Claude Managed Agents (beta, header `managed-agents-2026-04-01`) gives two of these failures their own code. Creating a session with async tools, set through the `async_tools` field, can return status 400 with the error code `async_tools_unsupported`. The message then contains one of two phrases:

* `does not support async tools`, which points to the model that the message names.
* `is not available for this session`, which points to availability for the caller or the session's configuration.

Each phrase is only part of the message, so the handler checks the code first and then looks for the phrase inside the text.